**Decision guide: a `url` or a `settings` marketplace source in Claude Code**

A marketplace source tells Claude Code where a plugin catalog comes from. Two types avoid cloning a repository for the catalog: `url` and `settings`. Both load from the `extraKnownMarketplaces` setting.

**Choose `url` when you host the catalog as a file.** The `url` field links straight to `marketplace.json`. Claude Code downloads that file alone, so none of the marketplace's plugins can use a relative-path source. If the host needs authentication, there are two fields:

- `headers` is a map of HTTP headers that Claude Code sends with the fetch.
- `headersHelper` is a command that prints headers, meant for values too short-lived to write into `headers`. It needs Claude Code v2.1.238 or later.

**Choose `settings` when you want no hosted file.** The catalog is written inline as `plugins`. The source's `name` has two constraints: it must be equal to the key it sits under in `extraKnownMarketplaces`, and it can't be one of the reserved marketplace names, such as `claude-plugins-official`. An item in `plugins` takes `name`, `source`, `description`, `version`, `strict`, `engines`, `headers`, and `headersHelper`. Each item's `source` has to be an object type, since a relative path would have no repository to resolve against.

**Choose neither when plugins are referenced by relative path.** Both types rule that out, for related reasons: `url` brings down only the catalog file, and `settings` has no repository behind it.